# Decision guide: what to settle before Claude builds an interactive tool, and what can wait

Claude builds interactive learning tools such as anatomy explorers, chemistry diagrams and historical timelines, and a more precise prompt yields a more sophisticated result. That does not mean everything must be written in the first message.

| Situation | Timing | What to do |
|---|---|---|
| You know a technical quirk from a previous Claude session or from your own debugging | Before the build | State it in the opening prompt. |
| The app is complex and has multiple components | Before the build | Raise the effort level in the model menu, or turn on thinking if your model has that toggle. |
| You have not decided on every refinement | Later | Raise it in a follow-up message in the same conversation. |

**Known quirks go first** because leaving them out costs iterations. The SVGs in the npm package `@ebi-gene-expression-group/anatomogram` illustrate this. They render invisible by default, and their UBERON ontology IDs, which identify the elements to target, get stripped during optimization. A prompt that omits both points leads Claude to write working code that shows a blank screen, followed by iterations of diagnosis.

**Effort or thinking is set in advance** because its purpose is to let Claude plan the architecture before it starts building.

**Refinements can wait** because Claude carries your aesthetic requirements, technical constraints and earlier design decisions through an extended conversation. You can plan a sustained building session and improve the tool step by step instead of trying to specify all of it upfront.